**Backing up data and seeing change history in Canopy**

For backups, a single project or the whole data set can be exported to JSON, and data can come in as a project imported from JSON or through a basic CSV import; a clear-all-data option is also listed. For history, every change to an issue (created, updated, commented, status changed and so on) is recorded locally only, without external logging, and shown in the issue's activity tab and a dashboard feed. Both features are required of Canopy, a JIRA-like app, by `prompts/canopy/BUILD_PLAN.md` in the archived repository anthropics/riv2025-long-horizon-coding-agent-demo.